Bringing an AI-powered skills development platform directly into the AI tools that people use is the purpose Udemy states for one of the plugins in the Claude plugin marketplace. In Udemy's words, the offering "brings our comprehensive AI-powered skills development platform directly into your AI tools." Its name is Udemy Business MCP, and it is listed under the title Udemy Business.